**Q: Legal asked me whether EFS and Enterprise Data Controls need two separate enrollments, and what terms apply. I'm new and have no idea where to look.**

One acceptance covers both. An eligible enterprise organization on Claude Platform accepts the terms from the Programs page in the Claude Console (platform.claude.com/settings/programs) and gets Enterprise Data Controls, which lets it turn off Anthropic Human Review on Anthropic-managed storage, along with Enterprise Frontier Safeguards (EFS), which lets it bring its own storage and do its own review.

Tell your legal team that Enterprise Data Controls is in beta on Claude Platform. It's available under your agreement with Anthropic, such as the Internal use only terms, the Commercial Terms of Service, and the Service Specific Terms. Read what getting access changes before accepting.